Sonnet 5.5 at medium effort with bigger pages (larger pages returned for long tool results) was the cost-constrained phone line option in the Claude Cookbook latency optimization eval of November 2, 2026. It matched the 0.65-second p90 time to first token of the top pick, Opus 5.5 at low effort with fast mode, at about a quarter of the price and 95.9% accuracy. The tradeoff was the full answer: its p90 time to last token, the wait for the entire response, was 5.1 seconds longer.